A contractor hired to add live video to a museum's interactive exhibit app has to split the job into tickets, and he needs to know the order in which the pieces run. The app is built in Unity.

The Unity Video SDK skill in the Zoom plugin for Claude, a partner-built plugin in Anthropic's knowledge-work-plugins repository, lays out a primary implementation path in five steps:

1. The backend generates a short-lived Video SDK token.
2. Unity initializes wrapper objects and event bindings.
3. Unity joins the session with a session name and user identity.
4. Unity updates the scene or UI based on SDK callbacks.
5. Unity leaves the session and disposes of wrapper resources cleanly.

Only the first step belongs to the server, and the other four happen in Unity. Event bindings are set up before joining, and cleanup is a step of its own, so it gets its own ticket.